**When the deployment keeps hooks on the device**

Wen built a plugin that formats files automatically. Connected from Claude Desktop to the department's Linux box, he finds the plugin's skills present but the formatting never happens.

In an SSH remote session, the Claude Code engine runs on the host, and a plugin can load there without its hooks. Wen should ask his administrator about these deployment causes:

- The device gets its configuration from the Enterprise Admin Console.
- The inference provider is the Claude API.
- Code sessions get `code` settings, not `cli` settings, from a Claude apps gateway.
- The device's Claude Code managed settings keep the plugin's hooks from running on the device, for example with `allowManagedHooksOnly` or a `strictKnownMarketplaces` list that doesn't allow the plugin's marketplace.

These are examples rather than a full list. Copying hooks also requires Claude Desktop 7.37095.0 or later, with macOS or Linux on both machines.